**Design note: language, tests and build in email-agent 1.0.0**

This note covers the engineering setup of the email-agent demo in anthropics/claude-agent-sdk-demos as it stood at version 1.0.0, released on 2025-08-01.

*Language.* The code was written in TypeScript, and the implementation included a class called `EmailSearcher`. That class name recurs in the release's testing work, since it was the subject of the unit tests.

*Tests.* Jest, a testing framework for JavaScript and TypeScript projects, was the basis of the test suite, which the release listed among its features and described as comprehensive. The testing work had three parts:

- Unit tests, meaning tests of individual pieces of code, exercised `EmailSearcher` functionality.
- Test coverage reporting was included; coverage measures how much of the code the tests run.
- A continuous integration setup was provided; continuous integration is the practice of running checks automatically as code changes.

*Build system.* Three configurations made up the build system of the 2025-08-01 release. One was the TypeScript configuration, matching the implementation language. Another was the Jest testing framework setup, matching the test suite. The last was the npm package configuration, npm being the package manager of the Node.js ecosystem.

Jest therefore appeared in two roles in version 1.0.0. As a feature, it was the framework in which the test suite was built. As part of the build system, it was a framework that had been set up next to the TypeScript and npm configurations.